**Q: I assumed the Bedrock setup steps for the Claude Code CLI were also how I'd get Bedrock working in the Code tab of the Claude Desktop app. Is that right?**

No, those steps are for the Claude Code CLI and IDE extensions. For the Code tab of the Claude Desktop app, the app itself has to be configured for Amazon Bedrock, and who does that depends on how it was installed.

If your organization installed the app, ask your administrator to configure it for Amazon Bedrock. If you install the app yourself, follow the single-machine setup steps and enter the connection and model values for Amazon Bedrock.